**Which routes deliver a key or a token to `ant` 2.0.0**

How a credential reaches the Claude API CLI (`ant`, version 2.0.0) depends on its kind. For an authentication token, set `ANTHROPIC_AUTH_TOKEN` or pipe the value in with `--auth-token-stdin`. For an API key, set `ANTHROPIC_API_KEY`, run `ant auth login`, or pipe the value in. Piping takes up the whole of standard input, so any request body must be written as flags. The flag that accepts a piped key, shown here fed by a secret manager, is `--api-key-stdin`:

```bash
op read op://vault/anthropic/api-key | ant --api-key-stdin models list
```